**How to add a pass/fail gate to a Claude ticket-routing evaluation (Python SDK)**

An evaluation script that returns correctness and token usage gives you measurements, but it cannot say whether a result is good until you fix thresholds. Two sample thresholds are 95 percent accuracy out of 100 tests and an average cost per classification, across 100 tests, that is 50 percent below your current routing method.

```python
import re
import anthropic

client = anthropic.Anthropic()

def classify(prompt, actual_intent):
    message = client.messages.create(
        model="claude-haiku-5-5",
        max_tokens=2048,
        output_config={"effort": "low"},
        messages=[{"role": "user", "content": prompt}],
    )
    if message.stop_reason == "refusal":
        return False, message.usage
    text = next((b.text for b in message.content if b.type == "text"), "")
    match = re.search(r"<intent>(.*?)</intent>", text, re.DOTALL)
    intent = match.group(1).strip() if match else ""
    return intent == actual_intent.strip(), message.usage

def passes(correct_flags, costs, current_cost):
    accuracy = sum(correct_flags) / len(correct_flags)
    average_cost = sum(costs) / len(costs)
    return accuracy >= 0.95 and average_cost <= 0.5 * current_cost
```

1. Call `classify` on 100 labeled tickets, with a prompt that asks for the intent in `<intent>` tags. A refusal counts as wrong, and its usage is kept because some refusals are billed.
2. Calculate each call's cost from the input and output tokens in the returned usage.
3. Give the results to `passes`, which compares candidate methods impartially and at scale.

When accuracy falls short in a complex scenario, even after standard prompt engineering and guardrail strategies, match the next step to the cause. A taxonomic hierarchy of classifiers fits 20+ intent categories. Explicit instructions or examples fit edge cases that you can foresee. Similarity search in a vector database, which retrieves the most relevant examples for each ticket, fits highly variable tickets and has been shown to lift accuracy from 71 percent to 93 percent. The classification recipe at https://platform.claude.com/cookbook/capabilities-classification-guide explains that method in detail.